Birdwatchers send full-size photos to an identification app on Claude Opus 5.5. The app keeps the newest ten pictures and swaps older ones for the text "[photo removed]".

Preserved thinking on the Claude API verifies replayed `thinking` blocks against an unchanged history. Dropping, downsizing or replacing an earlier image or document with a placeholder is diagnosed as `media_stripped` (kind `blocks_removed` or `blocks_modified`).

The first remedy is to downscale at ingestion, so the small version is the only one Claude ever receives. A `file_id` is meant only for bytes that would drift.

Because these photos arrive in user turns, a cap may be unavoidable. In that case the app strips deterministically down to cap-minus-headroom, for example to six photos when the cap is ten, which leaves room before the next strip. Each crossing of the cap is still an edit.